**Connector status versus app approval**

The **Sign-up with Claude** column in the Claude Console reports each connector's own status, and it needs a separate look because Anthropic can approve an OAuth app for signing in with Claude (beta) while not approving a connector submitted alongside it. Connectors can also join late. While the app is in review, **Submit for review** under **Connectors** on the **Settings** tab might be available; used from your default workspace, it adds connectors to that same review.